**I wrote one generic teardown helper that sends DELETE to any resource path. Will it work for both agents and sessions in Claude Managed Agents?**

Only for sessions. A session has two exits: DeleteSession (`DELETE /v1/sessions/{session_id}`) and ArchiveSession (`POST /v1/sessions/{session_id}/archive`). An agent has no delete operation, and the one way to retire it is ArchiveAgent (`POST /v1/agents/{agent_id}/archive`).

Think twice before making the helper fall back to archiving agents automatically. An agent's archive is permanent: the agent turns read-only, new sessions cannot reference it, and nothing unarchives it, though existing sessions continue. The SDKs mirror the split, since in Python and TypeScript `client.beta.sessions` offers `delete` and `archive` while `client.beta.agents` offers `archive` alone. Raw requests to this beta need `anthropic-beta: managed-agents-2026-04-01`.